The summarization recipe in the Claude Cookbook is a worked example for developers. It shows an example implementation of legal summarization, meaning the use of Claude to summarize legal documents and extract their key information. The recipe is available at https://platform.claude.com/cookbook/capabilities-summarization-guide, and a developer can visit it to see what such an implementation looks like.